After pushing new restrictions to forty machines, Anneke wants evidence that they took effect in Claude's coding sessions. Asking developers whether anything "feels different" has told her nothing.

Claude Desktop on third-party (3P) offers a direct check for Code, its embedded Claude Code interface. Anneke picks a test device that runs Claude Desktop 5.1231.0 or later and starts a new Code session there. She then looks for this message:

```text
Your organization's policy isn't fully applied on this computer
```

If the session shows it, the policy is not completely in effect on that computer, and she investigates the policy status on the device. One thing to check is whether Claude Code's own managed settings are present, since Claude Code then ignores Claude Desktop's managed policy by default. A session without the message is not proof of success: Claude Code can still leave out part of the policy.